An engineer writes a script to save copies of files that Claude produced during chats. Each saved "file" turns out to be a few lines of JSON with a name, a timestamp and a size, and none of them opens as a document.

The script is calling the metadata endpoint of the Claude Compliance API, `GET /v1/compliance/apps/chats/generated-files/{claude_gen_file_id}`. That endpoint describes a file that the assistant created via tool use, and it doesn't deliver the file's bytes.

Downloading is the job of the sibling `/content` endpoint. The engineer can keep the metadata call to learn the `filename` and, when available, the `mime_type` and `size_bytes`, and then request `/content` to get the actual bytes to write to disk.